An engineer at a logistics company is writing a dispatcher that receives the model's requests to operate a browser and sends each one to the right handler. She needs the common shape of those requests.

In the beta Messages API of the Claude Platform, each request is a tool use block, such as `BetaBrowserReadPageToolUseBlock`. For `read_network`, `read_page`, `right_click` and `screenshot`, the block has `type: "tool_use"`, an `id` string matching `^[a-zA-Z0-9_-]+$`, an `input` object, a `name` equal to the tool's name, and `toolset_name: "browser"`. The `id` pattern allows letters, digits, underscores and hyphens. Her dispatcher can check `toolset_name` first and then branch on `name`.

```json
{
  "type": "tool_use",
  "id": "call_03",
  "input": { "filter": "interactive" },
  "name": "read_page",
  "toolset_name": "browser"
}
```